**Four diagnostic skills compared: TikTok Ads Skills by PaidSync.ai**

Four skills in the TikTok Ads Skills by PaidSync.ai plugin, listed in the Claude marketplace, examine an existing TikTok advertising account for problems. They differ in what they inspect, as the listing describes them.

| Skill | Question it addresses | What it looks at |
|---|---|---|
| `tiktok-account-audit` | What state is the TikTok Ads Manager account in, end to end? | Tracking first; whether each ad group can leave learning on its optimisation event; attribution settings; campaign and ad group structure; budget split |
| `tiktok-pixel-events-check` | Is TikTok told about the sales and leads the account optimises for? | Each key event received by the TikTok Pixel and the Events API; deduplication by event ID; the click ID |
| `tiktok-creative-fatigue` | Which ads are wearing out? | Each ad's first half against its second half on CPM, CTR (destination), frequency and cost per result; from exports, hook rate as well |
| `tiktok-wasted-spend` | Which spend is not paying back? | Ad groups and ads with cost but no conversions; cost per result far above target; placements and audiences that only buy cheap views |

CPM is the cost per thousand impressions, and CTR is the click-through rate. Hook rate, in this plugin, refers to 2-second and 6-second views.

The audit is the widest of the four, and tracking is where it starts. Tracking is the whole subject of the pixel check, which goes down to individual events and IDs. Cost per result appears in both remaining skills but against different reference points: creative fatigue compares an ad's second half with its own first half, while wasted spend compares the figure with a target.